The stop reason `requires_action` means that an idle Claude Managed Agents session is waiting on your code. A client tailing the session's events therefore stays on the stream when a `session.status_idle` event carries it. The answering happens elsewhere in the loop: every paused call is handled at its own event, for example an `agent.tool_use` or `agent.mcp_tool_use` event whose permission is `ask`. In PHP the value is read from `$event->stopReason->type`.

```php
// requires_action: waiting on you, keep streaming
if ($event->type === 'session.status_idle' && $event->stopReason->type !== 'requires_action') {
    break;
}
```